**The May 2026 general availability target in the AirOps case study**

May 2026 was the planned date for general availability of an agent product that, when Anthropic wrote its customer case study, was still in alpha with a group of companies including AssemblyAI, Vanta, Xero, LegalZoom, Klaviyo, Carta, and Ramp. The product is the agent runtime from AirOps, a company that helps marketing teams win visibility in AI search. AirOps built the runtime on Claude together with the Claude Agent SDK, a set of developer tools for creating agents on top of Claude Code.